**Fetching a work item with AWS credentials**

A developer holding an AWS access key ID, secret access key and session token can read a self-hosted environment's work item by signing the request. The key pair goes in `--user`, the token in `x-amz-security-token`, and the workspace in `anthropic-workspace-id`. `$AWS_REGION` appears in both the host name and the signing string.

```bash
curl https://aws-external-anthropic.$AWS_REGION.api.aws/v1/environments/$ENVIRONMENT_ID/work/$WORK_ID \
    -H 'anthropic-version: 2026-10-21' \
    -H 'anthropic-beta: managed-agents-2026-04-01' \
    --aws-sigv4 "aws:amz:$AWS_REGION:aws-external-anthropic" \
    --user "$AWS_ACCESS_KEY_ID:$AWS_SECRET_ACCESS_KEY" \
    -H "x-amz-security-token: $AWS_SESSION_TOKEN" \
    -H "anthropic-workspace-id: $ANTHROPIC_AWS_WORKSPACE_ID"
```

This is the Claude Platform on AWS form of the beta Get Work Item call.